A podcast editor pastes a meeting identifier from an old spreadsheet, hoping to fetch that episode's recording, and gets back a bare `404`. He wants to know what to try next.

His tooling is the partner-built Zoom plugin for Claude from Anthropic's knowledge-work-plugins repository, which calls Zoom's hosted MCP server, a service exposing meeting and recording tools to AI agents. In the error reference of the plugin's `zoom-mcp` skill, a `404` is a possible downstream resource-not-found response. The fix is to re-discover the target with `search_meetings` or `recordings_list`. Since he is after a recording, he can list his own for the relevant dates:

```text
recordings_list
  userId: "me"
  from: "2026-03-01"
  to: "2026-03-06"
```

He then chooses a recording target from the results and passes its meeting UUID or recording ID as `meetingId` to `get_recording_resource`.